Claude Mythos 5.2 is available in AWS GovCloud (US) for cyber defense, together with Claude Opus 5.5 and Claude Sonnet 5.5. The access is for U.S. public sector security teams that are verified. Anthropic's announcement says that these verified cyber defenders can now find and fix hidden vulnerabilities with Claude Mythos in AWS GovCloud.